**Recovering after a resource is changed in the Console**

Changing, archiving or deleting a resource tracked in `claude-lock.json` from the Console makes `ant apply` stop with `refusing to apply`; adding `--force` overwrites the edit or builds a replacement. When the lost resource is the vault in Anthropic's Sentry triage quickstart, the deployment is paused, so the fix ends with an unpause:

```bash
ant apply --force --yes vaults
./agents/setup.sh
ant beta:deployments unpause --deployment-id $CLAUDE_DEPLOYMENT_ID
```

The first command makes a new vault, and `setup.sh` stores the credential in it and repoints `vault_ids`. The signal for this recovery is `runs.py` reporting `vault_archived_error` or `vault_not_found_error`.